An office manager at a design studio keeps a cheat sheet of Claude Code commands for the staff. One morning a designer tells her that the command-line messages no longer mention "extra usage" and asks whether the command on the sheet has stopped working.

The wording changed in Claude Code 2.1.144. That release renamed "extra usage" to "usage credits" across the CLI's text, and the slash command `/extra-usage` became `/usage-credits`. The release kept the old name working, so the designer can still type `/extra-usage`. To match what the CLI says from 2.1.144 onward, the manager can update the sheet to list `/usage-credits` and describe the feature as usage credits, noting that the earlier command name was retained.